**Coordinating Asana tasks, projects and goals from Claude**

Someone who wants to search, create, update or track Asana tasks, projects and goals while working in Claude needs a connection between the two products. That connection reaches Asana's Work Graph directly from Claude, and its stated purpose is coordinating those three kinds of work item. The Claude marketplace on claude.com offers it under the name Asana, as the Asana connector for Claude.